An engineer at a small accounting company has a handful of cloud functions that run only when called, and he wonders which kind of connection suits them in his Claude Code plugin. The plugin-dev toolkit's reference on MCP (Model Context Protocol) server types, in anthropics/claude-plugins-official, names serverless functions as a use case for the HTTP type, along with REST API backends, internal services and microservices. An HTTP MCP server is stateless, so each request is independent.

```json
{
  "api": {
    "type": "http",
    "url": "https://api.example.com/mcp"
  }
}
```

The URL above is an example. Before shipping, he works through the reference's five best practices for HTTP servers: use HTTPS for all connections, store tokens in environment variables, implement retry logic for transient failures, handle rate limiting, and set appropriate timeouts.